Giving an agent access to a secret-protected API or CLI that is not an MCP server has two answers in the Claude Managed Agents beta. The first choice has the secret substituted at egress: save it in a vault, the feature that stores credentials, as an `environment_variable` credential. The fallback applies where that cannot be used, for instance on a self-hosted sandbox that runs tools in your own infrastructure. There the secret stays host-side, and the agent makes the call through a custom tool.